**Parallel-subagent fanouts in the Claude Agent SDK**

A parallel-subagent fanout is a dispatch of many subagents to work at the same time. In the Claude Agent SDK, a large fanout can hit rate limits, and this is a known limitation to consider when designing a deployment. The recommended approach is to divide the work into smaller batches and avoid sending everything out in a single wide dispatch.